"Convergence over choice" is the Model Context Protocol (MCP) design principle holding that there should be one way to solve a problem in MCP. Supporting multiple approaches fragments the ecosystem, so MCP chooses a single well-designed path and accepts harder decisions upfront to deliver a more cohesive protocol. Convergence gets tested in extensions, and it gets committed in the specification.